So that a TRES Finance user sees the complete picture of their holdings, assets lacking a calculated cost basis are never dropped from the results. Rows with a null `costBasis` and a nonzero `calculatedBalance` go into their own group, called Group 2, while rows with a non-null `costBasis` form Group 1. The split happens only after all result pages are retrieved, and Claude is told to display both groups every time. This instruction comes from tres-cost-basis, a skill in the TRES Finance plugin for Claude Code.